**How can I tell whether the Claude Enterprise MCP tunnel install I'm about to remove has a certificate authority in common with the others?**

Compare fingerprints, and do it as the very first removal step. Print the certificate authority (CA) fingerprint of every install of the tunnel and write each one down. "Every" includes installs that are stopped, and it includes installs that sit on the same cluster or host as another one.

Point the fingerprint command at the right target each time. On Helm, that means the install's own name and its own cluster context. On Docker Compose, run it from that install's own deployment directory. You use the record later to decide which CAs stay and which ones an Owner (Owner or Primary Owner) can revoke.